The Historical Token Reconciliation tab of the TRES Finance Ledger Reconciliation report compares on-chain balances with book balances. A non-zero Check Open (T) or Check Close (T) means the two differ. The tres-report-analyzer playbook for Claude Code directs Claude to report how many assets show open drift, how many show close drift, and the largest drift amounts. The Historical Fiat Reconciliation tab gets the same treatment, expressed in fiat terms.